# Worked example: tracing a tool-using run of the Claude Agent SDK

This example follows Stage 1 of the guided demo in Anthropic's agent-sdk-workshop repository, a Python Claude Agent SDK agent on `claude-sonnet-4-6` with `ENABLE_TOOLS = True`. The request is a briefing on Tinplate Merchant Systems, a fictional company.

One of the agent's tools is defined like this:

```python
@tool(
    "search_company_news",
    "Search recent news coverage about...",
    {"company": str, "topic": str},
)
async def search_company_news(args: dict) -> dict:
    # read a DB, call an API, or run any other logic
    return {"content": [{"type": "text", "text": "..."}]}
```

During the run, the console prints calls such as:

```
→ calling mcp__research__search_company_news(company='Tinplate Merchant Systems', topic='product')
→ calling mcp__research__get_company_financials(company='Tinplate Merchant Systems')
```

**Reading the names.** Each call follows `mcp__<server name>__<tool name>`. The tools sit on a server registered in `mcp_servers` as `"research"`, so `get_company_financials` shows up as `mcp__research__get_company_financials`, both in tool calls and in `allowed_tools`.

**Reading the sequence.** No application code scheduled these calls. The model saw the tools in its context and picked the calls and their arguments. The SDK ran them and passed the results back, and that cycle, called the agentic loop, continued until the model had enough material to write. The developer's part was the tool functions, while orchestration belonged to the SDK.

**Reading the outcome.** The finished briefing is grounded in retrieved data, with specific dates, dollar amounts and recent product launches, all cited. A follow-up like "who did they hire recently and where did that person come from?" requires cross-referencing, and it sends the agent back to its tools.